"Agents and workflows" is the last of the eight topic modules in the Claude Academy course "Claude with Google Cloud's Vertex AI". It covers parallelization workflows, chaining workflows and routing workflows, then agents and tools, environment inspection, and workflows vs agents. The module ends with the Quiz on agents and workflows, listed at 5 minutes and numbered quiz 8 of 9. The Final assessment quiz comes next.